# Questions and answers: reviewing and removing seat tiers in Claude for government

Seat tiers control which Claude models users can access and how much they can spend. These answers are for organization owners and tenant administrators.

**How do I find my organization's tiers?**
Open **People > Tiers** in the organization admin portal. If you are a tenant administrator, click **Switch to org view** in the tenant view's footer to reach that portal.

**Can I see tiers where we hold no seats?**
Yes. The switch below the list also shows the tiers that your organization has no seats on.

**What does the banner starting "Anthropic has provided default seat tiers" mean?**
Anthropic has set up a self-managed seat tier for your organization to review. After you click **Review seat tiers**, there are two ways to finish: adjust the tier in the **Edit** form and click **Save**, or accept it with **Keep these values**.

**What is the Sort order field in the tier form for?**
It places the tier in the order in which tiers with a seat limit take new members. Lower numbers come first.

**How do I remove a self-managed tier?**
Open it from **People > Tiers** and click **Delete**. The tier is removed entirely, and deletion is permanent.

**Why was my delete refused?**
Something still refers to the tier. Either users remain assigned to it, or a group mapping on the **Group mappings** page points at it. Reassign or remove those references, then delete the tier.